**Q: We're shipping a feature soon and I've never written a launch announcement. What does Anthropic's stakeholder-update skill say it should cover?**

The stakeholder-update skill, part of Anthropic's Product Management plugin, names six elements for a launch announcement. It starts with what launched and why it matters. Key details come next, and the skill spells these out as scope, availability and limitations. After those come the success metrics, the rollout plan and the feedback channels. Launch is one of the skill's four update types, alongside Weekly, Monthly and Ad-hoc, and is defined as the announcement of a feature or product launch with its details and impact.